Zoom OAuth error 4709 has the message "Redirect URI mismatch." According to the OAuth error reference in the Zoom plugin for Claude, it occurs when the `redirect_uri` value is missing, null or incorrect. The recommended mitigation is to verify that `redirect_uri` is entered correctly. The same file's quick reference table adds a specific check, which is to confirm that `redirect_uri` matches the app configuration.